A reporting job that pulls token counts and spend from Claude Models on Google Cloud (Anthropic managed) needs three things in place. It must target the organization-level base URL. It must present Google Cloud credentials, because Admin API keys aren't accepted on this platform. And the identity behind those credentials must hold the permissions for the beta analytics endpoints or the legacy usage report. Exactly one predefined role supplies them: `roles/claude.admin`.